**Retrospective: A Claude API Savings Release We Could Not Explain**

*What happened.* After a `/claude-api cost-optimize` pass, an engineer took the report's shortlist table, started from the top row, and shipped three cost levers in one commit: a cheaper model tier, prompt caching, and a client-side prune of old conversation turns. Spend moved and so did quality, and nobody could say which change did what.

*Finding 1: the table was read as a sequence.* The shortlist sorts levers by savings ceiling, which put the model change first. The order of application is given by the numbering of the proposed diffs: free wins (levers that cost no quality), then effort and budgets, then model. Our draft had dropped the caption "ranked by savings ceiling, not application order", which exists to prevent this misreading.

*Finding 2: the levers were merged.* The workflow asks for one diff per lever so that each effect has an identifiable cause, with every diff tagged *applied and measured*, *proposed*, or *needs an eval*.

*Finding 3: the changes were applied without approved runs.* A lever should be applied and measured only after the measurement runs have been approved. Its entry then compares expected and measured cost per task and reports whether the pass rate held. We had neither comparison.

*Finding 4: a required page went unread.* The prune edited conversation history. Any plan with a lever that edits history, `system`, or `tools` must consult Anthropic's Preserved thinking page. On models that run the preserved-thinking check, a client-side edit of earlier turns invalidates later thinking.

*Action.* We reverted the commit, split it into three tagged diffs in application order, and requested approval for runs.